**The `description` on a Claude API memory store is just a note for humans browsing the workspace, right? I was going to leave something like "TODO" there.**

The agent reads it too. When you attach the store to a Managed Agents session, its `description` is added to the agent's system prompt, so write it to tell the agent what the store holds. It's optional free text capped at 1,024 characters.

```json
{
  "name": "coding preferences",
  "description": "Style conventions and past decisions for this repository."
}
```

If you omit it when calling the beta `POST /v1/memory_stores` endpoint, responses return `description` as an empty string, not `null`.